Authentication and attribution are different things in the beta Usage and Cost Analytics API on Claude Platform. A personal key authenticates a request, but the request is attributed to the linked user. Filtering on attribution with that key's ID therefore misses those requests, because `actor_ids[]=apikey_...` matches only usage credited to the key itself. The filter that follows authentication, and so captures all requests the key carried whoever the actor is, is `api_key_ids[]=apikey_...`.